L2 metrics are the diagnostic tier in the metrics-review skill of Anthropic's product-management plugin: detailed metrics used to investigate changes in L1 metrics, the skill's product health indicators. The skill lists five kinds. They are funnel conversion at each step, feature-level usage and adoption, segment-specific breakdowns (by plan, company size, geography, user role), performance metrics (page load time, error rate, API latency), and content-specific engagement, meaning which features, pages or content types drive engagement.